**Least privilege and compliance tracking for Claude Enterprise**

Enforcing least privilege, tracking compliance, and surfacing risk in Claude Enterprise all depend on seeing Claude identities, their access, the AI workspaces, and the sensitive data those hold. Orca Security's unified platform gives security teams that view. It is one of the available integrations for the Claude Compliance API, which the Primary Owner of a Claude Enterprise organization enables from Organization settings > API.